Before committing to a hosted browser vendor, Isabel, a technical lead, wants a checklist of every action Claude could request, so she can see which ones the vendor's API covers.

The beta toolset `browser_toolset_20260801` in the Anthropic TypeScript SDK has these members:

- Pages and tabs: `navigate`, `list_tabs`, `new_tab`, `switch_tab`, `close_tab`
- Reading: `read_page`, `get_page_text`, `read_console`, `read_network`, `find`
- Forms: `form_input`, `file_upload`
- Viewing: `scroll_to`, `screenshot`, `zoom`, `scroll`
- Mouse: `left_click`, `right_click`, `middle_click`, `double_click`, `triple_click`, `hover`, `left_click_drag`, `left_mouse_down`, `left_mouse_up`, `mouse_move`
- Keyboard: `type`, `key`, `hold_key`
- Other: `wait`, `javascript_exec`

Her driver, a subclass of `BetaAbstractBrowserToolset20260801`, overrides only the members the vendor supports. The rest are sent to the API as `enabled: false`. The method for the `type` member is named `type_`.